explain-automations is a skill included in the Workflow Builder for GoHighLevel plugin in the Claude marketplace. It does two things: it lists the workflows and automations in a GoHighLevel location, and it explains in plain words, step by step, what one of them does. The plugin's listing recommends it when someone asks which automations or workflows they have.